Autocomplete offers nothing when a TypeScript developer on a crossword-publishing tool types `client.beta.sessions.resources.create` to give the clue-editing agent a word list. She assumed that name because she had already used `sessions.create` and `environments.create`. For session resources in Claude Managed Agents (beta), the method that attaches something is `add`. Python and TypeScript share the same five names:

```
client.beta.sessions.resources.add
client.beta.sessions.resources.retrieve
client.beta.sessions.resources.update
client.beta.sessions.resources.list
client.beta.sessions.resources.delete
```

Her word list goes in through `add` as a `file` resource; `add` also takes a `github_repository`. Neither type works in a self-hosted environment, and a `memory_store` attaches only when the session is created. The SDK sends the `managed-agents-2026-04-01` beta header on these calls without extra code.